**Q: I assume that once Rippit has processed the data I can slice it up and also get it out into other software. True?**

True on both counts. With the Rippit plugin from the Claude marketplace, Claude can aggregate, pivot and filter results, and Rippit's listing says these operations work across millions of rows. For getting data out, Claude can enrich worksheets and then export them so that they can be used in other tools. The plugin's tool list includes names that match these capabilities: `aggregate_table`, `pivot_table`, `enrich_worksheet` and `export_worksheet`. Results can be summarized inside Rippit, or a worksheet can leave Rippit as an export for further work elsewhere.